**Q: How do I find out whether Access Transparency is already active somewhere in our company, and can I disable it if a teammate triggered it by accident?**

Ask your Anthropic account team; they can tell you which of your organizations and workspaces have Access Transparency. The feature records Anthropic personnel access to the data that it covers.

Disabling it isn't possible. Once Access Transparency is on, it can't be turned off, accidental trigger or not. This matters when you set up Enterprise Frontier Safeguards (EFS), the beta offering you configure in the Claude Console, because on Claude Platform, turning on EFS for a workspace is one of the actions that switches Access Transparency on for that workspace. Treat such steps as permanent when you plan.